# Seats, tiers and billing accounts in Claude for government

Access to Claude in a Claude for government deployment is counted in seats. A **seat** entitles one person to use Claude, and no seat exists on its own: each one belongs to a **seat tier**. For this reason, a tenant administrator allocates seats to an organization tier by tier.

Purchased seats reach organizations through **billing accounts**, which Anthropic sets up. The link between the two is strict in one direction and loose in the other. Every organization must be linked to exactly one billing account, but a single billing account can fund several organizations at once. When an account has a pool of seats, that pool has to be divided among the organizations that the account funds.

The division happens on the **Seats** page in the tenant admin portal, and it is the job of tenant administrators. The page deals in quantities: how many seats of each tier an organization holds. Deciding which people get which tier is a second step that belongs to the organization's owners, who assign seat tiers to users either one person at a time or by directory group.

Manual assignment is not the only route to a seat. Routing rules on the **Identity and access** page place new people in organizations, and a new person placed in an organization by such a rule can be given a seat automatically.

The chain therefore has three links: Anthropic sets up the billing account, a tenant administrator splits its pool among organizations, and organization owners put people on tiers.